Bringing a customer and an agent into one cobrowse session typically takes five steps in order: initialize the SDK on both parties' pages, generate a JWT token specific to each role, have the customer start a session and get a PIN, let the agent join with the PIN, and follow the session's states through session events. This is the Zoom Cobrowse SDK session lifecycle as laid out in the cobrowse-sdk skill of the Zoom plugin, a Claude plugin for planning, building and debugging Zoom integrations that is kept under partner-built in Anthropic's knowledge-work-plugins repository on GitHub.